# Design note: supervising workflow runs in a Managed Agents client

**Context.** Our application uses dynamic workflows, a beta feature of Claude Managed Agents in which the session's agent writes a program (a workflow) that runs other agents. An execution of that program is a workflow run. Users want to review a run's plan and watch its progress.

**Constraint.** Managed Agents has no approval step before a run. Writing the workflow and starting the run happen in the same agent turn.

**Decisions.**

*Ask for the plan in the instructions.* We tell the agent to describe the run and wait for approval before it starts anything.

*Compare the plan with what started.* As a run begins, the `workflow_run.created` event shows its name, description, and phases. We display these so that the user can check them against what was approved.

*Stop runs through the agent.* A run is stopped by asking the agent to stop it. Our "Stop" control makes that request, including for a run the user never approved.

*Show progress by phase.* A workflow can split its work into named stages called phases, such as "Read the contracts." Phase events are how a run's progress is followed, so the progress display is built from them.

*Track runs separately from the agent's turn.* The server executes workflows in the background, and we follow them on the session's event stream. During a run the agent can keep working, check on the run, or end its turn, so an ended turn doesn't mean the run is over.

*Support concurrent runs.* Several runs can be open in one session at once, so the interface keeps a list of runs and doesn't assume a single current one.